`auth: .appAttest(clientID:)` configures a `ClaudeLanguageModel` so that the app calls Claude with no API key inside it and no proxy behind it. The option belongs to Claude for Foundation Models, a Swift package in beta for iOS, macOS, visionOS and watchOS 27 (also in beta). Two conditions apply. Requests must go to the Claude API at `api.anthropic.com`, and the app must run on a physical device, because the Simulator and hardware without a Secure Enclave can't perform Apple's App Attest check.

```swift
ClaudeLanguageModel(
  name: .sonnet5,
  auth: .appAttest(clientID: "clid_...")
)
```